Going through every Claude model from Python takes no manual paging. The Anthropic Python SDK handles pagination of Models API results during iteration, provided that the loop or comprehension runs over the returned page object itself. Reaching into `.data` is the pattern to avoid when the goal is all models. The call that produces the auto-paginating page object is `client.models.list()`:

```python
all_ids = [m.id for m in client.models.list()]   # iterate directly, not .data
```